**Q: Aren't plugin skills in Claude Cowork fixed? I like /write-query, but it doesn't follow our team's practices.**

They aren't fixed. A plugin skill such as `/write-query`, the Data plugin skill that writes SQL and answers business questions, is a starting point. You can customize it with your own practices and expertise, or save the work from a task as a new skill of your own. A prompt like this covers either option:

```
Make what we've done in this task so far into a skill, or edit the /write-query skill with my feedback.
```

After a few minutes of conversation in Claude Cowork, the skill runs with your standards from then on.